At least 1 hour should pass after the configuration is applied before a Claude Enterprise organization turns on Claude Code cloud sessions and Remote Control, assuming it intends to use them. Earlier steps come first: local work is backed up and computers are prepared ahead of the change, and afterwards someone confirms the configuration on a computer and reviews which cloud features remained on. This sequence is the setup order for the unified HIPAA configuration.